**I bound the Vault Kubernetes role to `cma`, since that's obviously the Managed Agents namespace. Good?**

That binding is wrong. In a self-hosted Claude Managed Agents deployment, `cma` is the namespace of the sandboxes. The one that logs in to HashiCorp Vault is the server, and with the `kubernetes` method it presents its own pod's service account token. Bind the Vault Kubernetes role to the server's namespace and service account instead.

```yaml
secret_store:
  type: hashicorp_vault
  address: https://vault.internal:8200
  prefix: cma-server/prod/
  kubernetes: { role: cma-server }
```

This method is only for a Kubernetes install of your own whose server pod has a service account token. The server Helm chart doesn't provide one, so use `approle` with the chart.